The `openURL` path is labeled deprecated on the Android troubleshooting page of the Zoom plugin's virtual-agent skill, in Anthropic's knowledge-work-plugins repository. The page advises against relying on this command, written there in abbreviated form, as the primary flow:

```
{"cmd":"openURL"...}
```

Its preferred approach is an anchor or `window.open`, combined with a native interception policy. The warning is about using the command as the main flow.